**Q: The turn finished and I can see Replay Theater's hint saying "press r". How do I actually get the replay open?**

The Replay Theater mod for Claude Code gives you two ways once the turn has ended. The first is the slash command: type `/replay` and press Enter.

The second goes through the band above the prompt, where the hint is drawn. Press `ctrl+x` and then `Tab` to focus that band, and then press `r`. With the band focused, pressing Enter on the Replay button does the same thing. The "press r" in the hint refers to this second route, in which focusing the band comes first. Either way, the pane opens and shows the turn's file edits one diff at a time.